Hannah maintains a monorepo in which Anthropic's main TypeScript library has been pinned to one old version for months. She now wants to update only the AWS-specific package and leave everything else alone, and she needs to know whether that is allowed.

It depends on the target version. The AWS SDK package in the anthropic-sdk-typescript repository began requiring `@anthropic-ai/sdk` 0.136.0 or later in version 0.9.0, released on 2026-10-20. A pin below 0.136.0 does not satisfy that requirement.

To move to 0.9.0, Hannah should raise the `@anthropic-ai/sdk` pin in the same change, for example:

```json
{
  "dependencies": {
    "@anthropic-ai/sdk": ">=0.136.0"
  }
}
```

She can then upgrade the AWS package with its minimum met.